A game studio's tools programmer, Ilya, tracks the studio's add-ons for its Claude organization in a wiki table that drifts out of date. He wants Python code that registers, inspects, edits and retires them directly.

The Anthropic Python SDK provides this through the beta resource `client.beta.organization.plugins`. Two methods use /v1/organizations/plugins: `create(**params)` sends POST and `list(**params)` sends GET. Three use /v1/organizations/plugins/{plugin_id}: `retrieve(plugin_id, **params)` with GET, `update(plugin_id, **params)` with POST and `delete(plugin_id)` with DELETE. Create, retrieve and update each return a `BetaPlugin`, list returns `SyncPageCursor[BetaPlugin]`, and delete returns `BetaDeletedPlugin`. Only `delete` takes no extra keyword parameters. In the code, `client` is the SDK client.

```python
plugins = client.beta.organization.plugins
plugin = plugins.create(**create_params)
page = plugins.list(**list_params)
plugin = plugins.retrieve(plugin_id, **retrieve_params)
plugin = plugins.update(plugin_id, **update_params)
deleted = plugins.delete(plugin_id)
```